The sandbox chart, `kubernetes/chart`, starts the sandboxes in a Kubernetes database restore of self-hosted Claude Managed Agents. Deploying it restarts the dispatcher. First start any workers that you stopped, then run this from the top directory of the old archive, meaning the archive of the release that the backup came from:

```bash
helm upgrade cma kubernetes/chart --namespace cma -f cma-values.yaml --wait
```

The command covers one environment. Repeat it for each environment, substituting that environment's Helm release name, namespace, and sandbox values file.